**Nano Banana 2 as the first-frame step before Seedance R2V**

Nano Banana 2 (Gemini 2.5 Flash Image) composes the first frame of a video before that frame is fed into Seedance R2V, the reference-to-video model, in the workflow of the QuickDesign skill from the `quickdesign` plugin in anthropics/claude-plugins-community. The reason is cost. By the skill's figures, a Nano Banana edit costs about 12 credits, while a Seedance render costs about 250–500 credits. The skill says that chaining a wrong first frame into R2V wastes 50× the cost.